Access Transparency draws a line between people and machines. On the human side, Anthropic's internal tooling that can reach a customer's covered content (in-scope Claude Messages API and Claude Code prompts and responses) is instrumented to emit an event on each view. On the machine side, Anthropic's automated safety systems run in a secured pipeline with no interactive human access, and that work generates no `anthropic_access` events. A `cmek_preserve` preservation record is the one event that automated processing can initiate.